**We count completed subagents by tallying `agent.thread_message_received`. Can I reuse that counter on the per-thread streams?**

No, it would count the wrong thing. Claude Managed Agents (beta) names these events relative to the thread whose stream you are reading. Take one task that the coordinator delegates in a multiagent session:

| Stream | Event for that delegated task |
|---|---|
| Primary (session-level) stream | `agent.thread_message_sent` |
| The child's own thread stream | `agent.thread_message_received` |

On the child's stream, then, `agent.thread_message_received` can be the assignment arriving, and your tally would mark the subagent finished as it gets its instructions. The counter is also loose on the primary stream, where the same event covers an agent's question to the coordinator as well as its report.